**Primer: Claude's thinking for teams that build on AWS**

AWS customers can reach Claude through three offerings, and all three support thinking, the stage in which Claude works through a problem before answering. The difference lies in which API carries it.

| AWS offering | Messages API | Managed Agents |
| --- | --- | --- |
| Claude Platform on AWS | Available, all models | Available, all models |
| Amazon Bedrock | Available, all models | Not listed |
| Amazon Bedrock (bedrock-runtime) | Available, all models | Not listed |

A team that sends its own Messages API requests can therefore use thinking on any row of the table. A team that wants thinking inside Managed Agents has one AWS choice listed, which is Claude Platform on AWS.

That offering belongs to a group of three platforms on which thinking appears for both APIs and for all models. The other two members are the Claude API and Claude Models on Google Cloud (Anthropic managed). A design that mixes Messages API calls with Managed Agents has matching thinking support across those three.

Choosing Managed Agents also changes who configures the feature. Thinking is always on for an agent, whichever model it uses. Managed Agents sets the thinking configuration itself, so the agent definition contains no `thinking` field to fill in. The developer's lever is effort, set on the agent's model. During a session, thinking is reported through an `agent.thinking` event, which carries no text.

For example, a nightly batch of Messages API analysis requests can use thinking on Amazon Bedrock, while an agent defined in Managed Agents would run on Claude Platform on AWS.